`group_member_added` is a Claude Compliance API activity type recording that one or more members were added to a group. The required `group_id` is the tagged ID of that group. The optional `member_ids` array of strings lists the tagged IDs of the added members. These are user IDs, or service account IDs of the form `svac_...` when a service account was added. To list only these activities:

```
GET /v1/compliance/activities?activity_types[]=group_member_added
```